Feedback that an ordinary user gives an Asana AI agent affects only the task at hand. Making feedback permanent, undoing it, or deleting something from the agent's memory is reserved for admins and editors, although giving feedback on a task is open to anyone. This division is the one role-based restriction on shared memory, the feature that lets Asana's agents, called AI teammates, retain information from previous instructions.